**Q: How much enterprise interest does Quantium report for Claude Cowork?**

A great deal, by Justin Spratt's account. Speaking to Anthropic in a Claude Enterprise customer Q&A, the executive at Quantium, an AI and data analytics company headquartered in Australia, said: "The demand for Cowork is enormous. Every CIO and CISO we talk to is asking about it." CIOs and CISOs are the chief information officers and chief information security officers, and the claim covers the ones Quantium speaks with. Cowork lets Claude access local files and complete tasks autonomously. In the same answer Spratt said Quantium was carefully weighing Cowork's increased capability against its trust obligations, with identity management a major component.